**Where should a skill's gotchas live?**

**Q:** I'm trimming my Agent Skill by moving material out of `SKILL.md` into `references/`. The list of environment quirks seems like obvious reference material. Move it too?

**A:** Leave it where it is. Gotchas, the environment-specific facts that defy reasonable assumptions, belong in `SKILL.md` so that the agent reads them before it encounters the situation they describe.

A separate reference file does work if the skill tells the agent when to load it. The catch is that for non-obvious issues, the agent may not recognize the trigger, so it might not open the file when it matters. Move other detailed reference material to `references/` to save space, and keep the gotchas in the main file.